**Attributing usage when one script spans three workspaces**

An admin wants to follow usage account by account and confirm that it is legitimate, while a script needs admin endpoints and three workspaces. Both goals fit a key tied to an account and scoped to the organization. Such a key reaches admin endpoints, and it reaches each workspace provided that its account is a member there and can use the API. A script that needs just one workspace can use single-workspace scope. The keys offering this choice are service account keys and personal keys, introduced in the Claude Console on August 27, 2026.